**Q: Canva autofill returned `status: success`. Done?**

Not yet. The gotchas file for the social-content-engine skill, in Anthropic's small-business plugin, warns that a successful autofill job means only that Canva accepted the request and produced a design. It does not mean that the design contains the right images. If an `asset_id` was empty, stale or wrong-typed, the job still returns `status: success` and the design renders with default placeholder graphics.

In the file's bad example, the job status is success and `result.design.id` is present, so the designs go to the owner, who finds stock landscape graphics in 3 of 4 designs. The file says the only way to know is to look at the rendered output.